Before leaving for the week, an engineer needs to tell a colleague what he changed and why. If he built the feature with the `/feature-dev` command from Anthropic's Feature Development Plugin, the last of its seven phases produces that record. Phase 7 (Summary) exists to document what was accomplished. It marks all todos complete and then summarizes four things: what was built, the key decisions made, the files modified, and suggested next steps. The plugin's README illustrates this with an OAuth authentication feature. That example lists an OAuth provider abstraction supporting Google and GitHub as built work, records adding OAuth state to prevent CSRF as a decision, names `src/auth/OAuthProvider.ts (new)` among the modified files, and suggests adding tests for OAuth flows.